**Is only the empty project removed when its retention period ends?**

*I assumed that when a Claude Enterprise project expires, its conversations get left behind as standalone chats. Have I got that right?*

That's a mistaken assumption. When a project reaches the end of its custom retention period on the Claude Enterprise plan, the project is deleted along with any chats and artifacts inside it. The contents go with the container. The period is measured from the project's last update, which includes creating a chat in it or modifying its knowledge base. Once the period has passed, the deletion is permanent, and neither the project nor its chats and artifacts can be recovered.